Hundreds of visitors a day will ask a museum's kiosk about the exhibits, and the contractor building it is sketching which calls fire when someone taps "Start".

With Claude Managed Agents, a beta feature, the order is mandatory: Agent once, then Session on every run. An agent is the saved configuration, stored as a `/v1/agents` object; a session is one run that uses it. Every session references an agent that already exists, so the kiosk cannot begin with the session.

The contractor's plan has three parts:

1. Before opening day, call `POST /v1/agents` a single time to define the museum guide.
2. Store the returned ID, for example `agent_abc123`.
3. On each tap, call `POST /v1/sessions` with that stored ID.

The thousandth visitor's session points at the same agent ID as the first visitor's.